AI recaps, in the Windmill HR connector for Claude, are weekly AI-generated summaries of each employee's work. They are surfaced automatically from connected work tools, and the connector lets a user pull them into a Claude conversation. The recaps also serve as part of the context, alongside feedback and 1:1 notes, that the connector can gather when a performance review is being drafted.